**Total beginner here. I keep seeing "extended thinking" and "adaptive thinking" for Claude. Who actually decides how much the model thinks in each?**

With adaptive thinking, the model decides. It chooses how much to think, and you steer that choice through the effort parameter. With extended thinking, the control is manual: it is the `budget_tokens` mode found on earlier Claude models.

So the two names describe different modes and aren't interchangeable. Claude Mythos 5.1, Claude Fable 5.2, Claude Opus 5.6 and Claude Sonnet 5.6 use adaptive thinking that is always on. Claude Haiku 5.5 is listed with adaptive thinking too, without the always-on label. A tutorial that sets `budget_tokens` is describing extended thinking on an earlier model.